# When the address from Claude is "back" or has no https://

A research assistant gathers citations from library catalogs. Its browser code assumes every address is a complete link, and it breaks on `iana.org` and on the word `back`.

Both are valid in the beta browser toolset of the Anthropic Python and TypeScript SDKs. In a driver's `navigate` method, `input.url` is `"back"`, `"forward"`, `"reload"`, or a URL that passed your URL policy, the function that refuses unwanted addresses. The URL arrives exactly as Claude wrote it, so the scheme may be absent.

Your backend has to handle the three keywords and complete a bare address. In Anthropic's example driver, the backend's `goto` and the URL policy both prepend `https://` when no scheme starts the URL. The policy's Python check looks like this:

```python
SCHEME_PREFIX = re.compile(r"[a-z][a-z0-9+.-]*:", re.IGNORECASE)
with_scheme = url if SCHEME_PREFIX.match(url) else f"https://{url}"
```

Applying the same rule in the backend makes the address you open match the one the policy checked.